An engineer launches Claude Code with `--permission-mode auto` and lands in Manual mode (`default`). Pressing Shift+Tab never reaches auto mode, and after a plan is approved in plan mode the offer is auto-accept edits. The same fallback to Manual mode would happen if a settings file or the built-in default had picked auto mode. All of this follows from one line in the administrator-deployed managed settings, written at the top level and outside the `permissions` object: `"disableAutoMode": "disable"`.